In a home-renovation budgeting tool, two functions talk to the Claude API. One condenses a long chat, and the other sends ordinary turns. The developer added a beta flag to the first function only, reasoning that the summarizing call is the only special one.

That setup is incomplete. On-demand compaction, the beta feature in which the `compaction` parameter makes Claude return a signed summary block, requires the header `compact-2026-09-04` in two places. The request that asks for the summary needs it, and so does each later request whose `messages` include the signed `compaction` block. Since the block stays at the front of the history, the ordinary-turn function needs the header from then on. With the Python SDK, both functions call `client.beta.messages.create` and pass:

```python
betas=["compact-2026-09-04"]
```